The MCP Agents Interest Group does not build or standardize general-purpose agent frameworks and runtimes. That exclusion covers internal choices about planning, memory, model selection, and orchestration. The group concentrates on behavior at the interoperability boundaries of the Model Context Protocol (MCP), and the implementation internals of hosts and servers fall outside its focus.